# Design note: branches in a weather agent's tool loop

This agent uses the Claude API with a client tool named `get_weather`, which our code runs, and a server tool, which Claude runs internally. The loop answers each client `tool_use` block with a `tool_result` block in a `user` message.

**The weather service is down.** The error text goes into `content` with the error flag set, after which Claude can call again or tell the user about the outage:

```json
{"type": "tool_result", "tool_use_id": "toolu_01A09q90qw90lq917835lq9", "content": "ConnectionError: the weather service API is not available (HTTP 500)", "is_error": true}
```

**A required argument is missing.** The conversation continues with an error naming the gap, so that Claude can reissue the call with the value filled in:

```json
{"type": "tool_result", "tool_use_id": "toolu_01A09q90qw90lq917835lq9", "content": "Error: Missing required 'location' parameter", "is_error": true}
```

An invalid call typically signals that Claude had too little information about the tool. While developing, we therefore expand the `description` values in the tool definitions and rerun the request, which is the best approach at that stage. We also set `strict: true` on the definitions, enabling strict tool use so that inputs follow our schema.

**A server call is still pending.** A response may pair a `get_weather` call with a `server_tool_use` block that lacks a result. Our reply then contains only the client `tool_result` blocks, and the `tools` array stays unchanged. Provided Claude called the server tool directly, the API runs it on that request, and its result block comes first in the following response.